`EnvironmentWorker.handle_item()` (also `.handleItem()` / `.HandleItem()`) services one already-claimed work item in a self-hosted Claude Managed Agents environment, and it fills in missing values through fallbacks:

- IDs come from `ANTHROPIC_WORK_ID`, `ANTHROPIC_ENVIRONMENT_ID` and `ANTHROPIC_SESSION_ID`.
- The key comes from the worker's own `environment_key`, then from `ANTHROPIC_ENVIRONMENT_KEY`.
- The per-session secret comes from `ANTHROPIC_WORK_SECRET`.

As a result, it needs no arguments inside an `ant beta:worker poll --on-work` container.